Saved Claude reasoning can be tied to its surroundings in ways that matter when a conversation is reused. The preceding messages, tool definitions and system prompt bind a thinking block on models that have preserved thinking. The account matters for some models, whose blocks are usable only in the originating account or one linked to it. The platform alone isn't a barrier, because a thinking block's `signature`, the encrypted full thinking, is usable across platforms.